Developers who want to see the category of a refusal in their tracing data from a Go application can get it from the Anthropic Go SDK. The client began recording that refusal category on 2026-12-14, with version 2.22.0, and the place it writes it is the client's OpenTelemetry spans.